**The response lists a dropped block at `messages.5.content.0`. Is that index trustworthy, and what do I do with it?**

Yes. In the Claude API's `input_transformations` array (beta header `thinking-binding-controls-2026-08-01`), `path` is always the block's place as you sent it. The position in the "The block is bound to a different conversation" 400 error doesn't carry that guarantee.

If this is the first entry with reason `prefix_binding_mismatch`, meaning that earlier content differs from what the block recorded, it marks the end of your search. Take `system`, `tools`, and `messages` up to `messages.5.content.0`, and compare them with the conversation as it stood when Claude produced that block. Should the array list every thinking block in the conversation, examine `system` and `tools` before anything else.